**What `dismissed` can hide**

`dismissed`, as the `decision` on an `admin_connector_request_resolved` activity, doesn't always mean a simple denial. In the Compliance API's Activity Feed for Claude Enterprise, setting a block that bars a connector from member requests is recorded with that value too. Removing a block on its own is recorded as `approved` with `resolved_count` equal to `0`. The activity itself never states that a block was set or removed.